# Troubleshooting: A Receipt Arrived but the Financial Dashboard Did Not Change

**Applies to:** the Finance Email Tracker, a TypeScript sample listener from the UI State and Components Specification of the email-agent demo in `anthropics/claude-agent-sdk-demos`. Its config uses `id: "finance_email_tracker"`, `enabled: true` and `event: "email_received"`, alongside a `name` and `description`, so begin by comparing your copy against those values.

Next, read what the handler returned. Every `ListenerResult` must carry `executed`, a boolean, and `reason`, a string. An optional `actions` array of strings lists the email actions that were taken. The sample produces three kinds of result.

**`executed: false`, reason starting with "Not a financial email".** The AI classification returned `isFinancial: false`, or its `confidence` fell below 0.7. The score appears inside the reason text. This exit comes before any write, so the dashboard state and the labels are unchanged by design.

**`executed: false`, reason starting with "Error:".** Something threw inside the handler, and the surrounding try/catch reported it:

```typescript
} catch (error) {
  return {
    executed: false,
    reason: `Error: ${(error as Error).message}`
  };
}
```

Order matters when you read this case. The listener saves state first and calls `addLabel` afterward, so a failure during labeling can leave the dashboard updated even though `executed` is false.

**`executed: true`.** The state was saved, and the email received two labels through `context.addLabel(email.messageId, ...)`: `Finance` and `Finance/<category>`. The `actions` array then holds `labeled:Finance` and `labeled:Finance/<category>`. If the totals still look the same, check the classified type in the reason, because a type of `other` adds nothing to the expense or income lists.